# How to use the web-artifacts-builder skill in Claude.ai

An artifact is interactive, editable content, such as code or a document, that Claude creates and shows next to the chat. A frontend has to be a single HTML file to render properly as an artifact. Anthropic wrote on November 12, 2025 that, for this reason, Claude's default in claude.ai was to put the whole frontend, CSS and JS included, into one HTML file, which held back the quality of what it built. The web-artifacts-builder skill is Anthropic's answer to that limit.

**Steps for the user**

1. Enable the web-artifacts-builder skill in Claude.ai.
2. When building an artifact, ask Claude to "use the web-artifacts-builder skill".

**What the skill then provides**

1. It relies on Claude's ability to use a computer.
2. A script helps Claude efficiently set up a basic React repo.
3. The skill guides Claude to work across multiple files with modern web technologies like React, Tailwind CSS and shadcn/ui.
4. Once editing is done, a script bundles everything into a single file using Parcel, which satisfies the single-HTML-file requirement.

**Why it is built this way**

Anthropic started from a hypothesis: a human developer confined to HTML/CSS/JS in a single file could be expected to produce only very basic frontends, so Claude should generate more impressive artifacts if instructed to use richer tooling. The scripts reflect what Anthropic calls one of the core benefits of skills. When scripts execute boilerplate actions, Claude can minimize token usage while increasing reliability and performance.